`qbo_accounting_get_sales_by_product_summary` is the QuickBooks connector call that breaks sales down by product. Trap 5 of the QuickBooks report traps file in Anthropic's Small Business plugin (`small-business/shared/quickbooks-report-traps.md` in the `anthropics/knowledge-work-plugins` repository) warns that it can cover only a fraction of a company's revenue. Any income booked without product detail is left out of it and out of every other product-level view. The file gives deposits, journal entries and café takings as examples of such invisible revenue.